It is month end, and the finance team at a chemicals firm reports that everything is crawling. Tomasz, the on-call database administrator, has to work out whether a heavy query, a shortage of memory or sessions waiting on one another is behind the slowdown in SAP HANA.

The SAP HANA CLI plugin for Claude Code has two categories of tools for this kind of investigation. Performance monitoring covers expensive statements, memory usage, blocking sessions and deadlocks. System administration covers health checks, diagnostics and INI configuration. With the plugin installed and credentials configured, Tomasz can ask Claude in plain words, using examples from the plugin's Claude marketplace listing. "Show me the most expensive SQL statements" targets the heavy queries. "Check system health and memory usage" draws on both categories.